To confirm that an Anthropic MCP tunnel token is present in `.env` while keeping its value off the screen, one can match its prefix quietly with `grep -q '^TUNNEL_TOKEN=eyJ' .env`. Later certificate and configuration steps need values such as `TUNNEL_DOMAIN` in the current shell, and `set -a && . ./.env && set +a` loads them from the same file. Both techniques are used in the credentials step of `/create-docker-mcp-tunnel`, the mcp-tunnels plugin's command.